Needing her terminal back, a developer of a knitting-pattern converter hesitates over the keyboard. She has been chatting with her agent for twenty minutes and fears that quitting will destroy the conversation, so she has been opening extra windows instead.

Leaving is safe. Her agent runs on self-hosted Claude Managed Agents, on the Docker Compose development stack, and she joined its session with this `ant` CLI command:

```bash
ant beta:sessions connect "$SESSION_ID"
```

The command opens a chat view of the session. Pressing Ctrl+C in that terminal only leaves the chat, and the session keeps running.

The sandbox container that executes the agent's tools follows a schedule of its own. It exits about a minute after a turn ends, and the session's next message starts a new container.